Getting Claude Platform or Claude Enterprise to work with a key from your own Azure Key Vault starts in Azure, where you create the key and grant Anthropic access to it. The key is then put to use on the Claude side. This feature is called customer-managed encryption keys, or CMEK. Instead of working through the steps by hand, you can ask Claude Code to handle the configuration with this prompt:

```text
/claude-api help me configure a customer-managed encryption key with Azure Key Vault
```